Open Safety Cases come first when you change or remove a workspace's customer-owned Amazon S3 bucket in Enterprise Frontier Safeguards (EFS, in beta). Respond to each one that the workspace has, and wait until they close. Only then change or remove the bucket. In the reverse order, Anthropic might not read your response file.